**Getting "Check which account you're signed in to" after Okta SSO, and Claude Code complains about my email as well. Related?**

They can be. Both are symptoms of an Okta SSO/SCIM email mismatch, where the email used to provision your Claude seat through SCIM differs from the email that single sign-on (SSO) sends at login. It occurs on Enterprise plans and in Console organizations that use SCIM provisioning.

The "Check which account you're signed in to" message appears when the SSO callback shows a different email than the one you entered at login. In Claude Code, the CLI shows an email mismatch error during the authentication flow. A person may see one or several symptoms. Your Okta admin can confirm the cause by comparing the SCIM and SSO email mappings.